Mythos is the only family among the current recommended Claude models that comes with an access condition. Its three models, `claude-mythos-5-2`, `claude-mythos-5-1` and `claude-mythos-5`, are Active for verified organizations only. For Claude Mythos 5.2, verification happens through Anthropic's verification programs, such as the Cyber Verification Program. The current Fable, Opus, Sonnet and Haiku models on the Claude API are listed simply as Active, with no such condition attached to their status.